**Design Note: What a Chat Client for Claude Managed Agents Must Track**

This note covers a chat interface built on Claude Managed Agents, whose core concepts are the Agent (`/v1/agents`), Session (`/v1/sessions`), Environment (`/v1/environments`) and Container. The container has no endpoint of its own, so the client's calls go to the other three.

**Where work happens.** Anthropic's orchestration layer runs the agent loop. The container is an isolated instance that executes tools such as bash, file operations and code, and the loop reaches it through tool calls. The client does not host that loop. Its part is to exchange events with the session.

**Activity indicator.** The lifecycle is `rescheduling -> running <-> idle -> terminated`. A new event takes a session from `idle` to `running`, and it drops back to `idle` once the work is done. The interface shows a working indicator during `running`.

**Input rules.** Free text is held back when `stop_reason` is `requires_action` (the session is waiting on the client) or `budget_reached` (it is paused at its budget). In those states only settle events get through, meaning events that close out work already underway: `user.tool_confirmation`, `user.tool_result`, `user.custom_tool_result` and `user.interrupt`. Confirmation and interrupt controls therefore stay enabled.

**Async tools.** When async tools are in use, a session waiting on the client usually takes a `user.message` too. The text box can stay open in that case, but because this holds only usually, the client must handle a message that is not accepted.